An OTLP endpoint that rejects a compressed span delivery from the Claude API with status `400`, `406`, `415` or `422` immediately gets a second request holding the same spans, this time uncompressed. For roughly a day afterward, deliveries to that telemetry destination usually arrive uncompressed as well. This is the fallback from the API's normal OpenTelemetry delivery format, which compresses requests with gzip and labels them with `Content-Encoding: gzip`.